notion-spec-to-implementation is a skill in the Notion Memory plugin, which is listed in the Claude marketplace. Its described function is to turn product or tech specs into concrete Notion tasks that Claude Code can implement. The plugin's listing adds that the skill breaks spec pages down into detailed implementation plans, and that those plans have clear tasks and acceptance criteria.